Creating an agent, updating it to a new version, listing its version history and archiving it are all ways of using agent configurations in Claude Managed Agents, which is a beta feature on every model. A developer who asks which beta header that feature needs gets a single answer. The value starts with `managed-agents` and ends with the date `2026-04-01`, written in full as `managed-agents-2026-04-01`.